**Self-check: true or false about oversized MCP output in self-hosted Claude Managed Agents**

The statements below concern a self-hosted Claude Managed Agents server (access is requested through an Anthropic account team) calling tools on Model Context Protocol (MCP) servers, which let agents work in other systems. Decide on each one before reading the answer.

**1. "When a tool sends back 12 MiB, the model gets the first 8 MiB."**

False. A response larger than 8 MiB is refused rather than trimmed to fit. The model reads an error instead of the tool's result.

**2. "The most that the server will store for one MCP tool result is 8 MiB."**

True. Storage for a result goes up to 8 MiB and stops there.

**3. "Any result under 8 MiB arrives at the model complete."**

False. Staying under the limit avoids the refusal, but a long result can still be shortened, leaving the model with only part of what the server stored.

**4. "Refusal and shortening are two names for the same behavior."**

False. They are separate ways of handling large output, and they apply on opposite sides of 8 MiB:

| Response size | What the server does | What the model reads |
|---|---|---|
| Over 8 MiB | Refuses it | An error |
| Long, but within 8 MiB | Stores it | Possibly only part of it |

**5. "An oversized response produces the `400` error about a host that isn't allowed."**

False. The message `MCP server URL host "{host}" is not allowed` is returned when you save an agent whose MCP host is missing from the allowlist. The size refusal concerns a tool's response, and the model is the one that reads the error.